**Pull request description: continue mixed Claude tool responses without special cases**

*What changes.* Our Python loop for the Claude Messages API tried to detect server tools (tools the API runs, like web search) that were left unexecuted beside our own client tool calls. This PR deletes that detection and treats all `tool_use` responses alike. We don't enable Resumable Messages (beta), which has its own steps.

```python
while response.stop_reason == "tool_use":
    messages.append({"role": "assistant", "content": response.content})
    results = [
        {
            "type": "tool_result",
            "tool_use_id": block.id,
            "content": execute_tool(block.name, block.input),
        }
        for block in response.content
        if block.type == "tool_use"
    ]
    messages.append({"role": "user", "content": results})
    response = client.messages.create(
        model="claude-opus-5-6", max_tokens=1024, messages=messages, tools=tools
    )
```

Here `execute_tool` is our function that runs a client tool and returns a string.

*Why it works.*

- The assistant content goes back unchanged after the earlier messages, and `tools` is the same array, so a waiting server tool stays defined.
- The filter on `"tool_use"` yields one result per client call and none for `server_tool_use` blocks. The API adds our results to the unfinished turn and runs the waiting tool itself.
- The user message has no text. Content ahead of the results, or a skipped result, returns a 400 `invalid_request_error` that includes "`tool_use` ids were found without `tool_result` blocks immediately after".
- When Claude called the server tool directly, the next response begins with that tool's result block. We append it as its own message, so history reads first response, our results, next response, with no merging.

*Not covered yet.* A response that includes a `container` needs its ID sent back, and a waiting `mcp_tool_use` block needs the same `mcp_servers` repeated. The snippet handles neither.